A veterinary clinic's receptionist has an idea for a desktop tool that lists the day's callbacks. She has never written software, and she has heard that shipping a desktop program involves packaging, code signing, and secret keys. She wants to know how much of that she'd face.

With Claude's "Install as app" feature, in beta in Claude for Mac and Windows since November 24, 2026, there are three steps. She describes the app to Claude. She tries it as an artifact, the working output Claude produces. Then she clicks "Install as app."

She doesn't have to package the app or sign it. The app uses her Claude account, so there is no API key to obtain and no separate login to set up. After installation, the callback list gets its own icon and opens in its own window.